**Decision guide: setting up a first prompt eval for Claude**

A prompt evaluation (eval) measures how well a prompt performs on sample inputs. The typical workflow runs in this order: draft a prompt, create an evaluation dataset, feed the prompts through Claude, pass the responses to a grader that scores them, and finally change the prompt and repeat. Several choices come up before the first run.

**Is a particular tool required?** No single way of assembling the workflow is prescribed. Open source tools and paid tools are both available. Knowing the five core steps is what allows a small start, with room to scale up as needed.

**What goes in the dataset?** Look at the inputs of the prompt template, because the dataset holds the sample values that get merged into it. When the only input is the user's question, as in a Python template ending in `{question}`, the dataset is a list of different questions. "What's 2+2?", "How do I make oatmeal?" and "How far away is the Moon?" make up one such list.

**Who writes the records?** There are two routes:

- Assemble the records by hand.
- Generate them using Claude.

**How many records?** The example in the Claude Academy course "Claude with Google Cloud's Vertex AI" begins with just three questions. Real-world evaluations might contain tens, hundreds or even thousands of records, so a small first dataset can grow while the five steps stay the same.